**Q: Do I have to write my own Slack and GitHub integration code for a Claude Managed Agents agent, and when does it need my tokens?**

Use MCP servers instead. In Claude Managed Agents, an agent reaches third-party services such as GitHub, Linear or Slack through MCP servers declared in its agent config.

Every MCP server implies a credential. Linear MCP, for example, means you need a Linear API token. Note each one while you design the agent, but supply it later, at session setup: use an existing vault or `vaults.create()`, then call `vaults.credentials.create()` for each declared MCP server.

Under `limited` networking, the environment also needs `allow_mcp_servers: true` or every MCP server domain in `allowed_hosts`. Otherwise session creation fails with a 400 that names the blocked hosts.